Config overrides for browser toolset actions in the Claude beta Messages API are defined action by action, with a separate object for each. Overrides for listing tabs with `list_tabs` are described by `BetaBrowserListTabsConfig`. Those for pressing and releasing the left mouse button, `left_mouse_down` and `left_mouse_up`, use `BetaBrowserLeftMouseDownConfig` and `BetaBrowserLeftMouseUpConfig`. The drag action `left_click_drag` has `BetaBrowserLeftClickDragConfig`.